**Troubleshooting: a workflow run was refused or ended with an error**

These entries cover workflow runs in Claude Managed Agents (beta, header `managed-agents-2026-04-01`). A workflow is a program that the agent writes to run many agents, and a run is one execution of it on the server.

**`workflow_run.error` with `error.type` of `max_workflow_runs_error`.** The session already has its maximum of open runs, 10 by default. Idle runs occupy slots too. The server refused the new run, and the agent's tool call failed. The cap concerns runs open together; the number started over the session's life is unrestricted.

**`workflow_run.error`, and no run exists.** Besides its published limits, the server enforces other limits on workflows that are not listed. A workflow that is already over one of them when the agent tries to start it is refused.

**`workflow_run.error`, then `unknown_error`.** This sequence can occur when a run starts normally and crosses one of those unlisted limits later.

**`workflow_run.error`, then `program_error`.** After the start, the server can discover that the workflow violates one of its rules for workflows, other than a limit. The run can then end with `program_error`.

**`program_error` after threads failed.** The same result also appears when a thread's rate-limited or overloaded model request exhausts its retries and the workflow allows that failure to end the run. The result does not state the cause, so read the events of the failed threads.

**`timeout_error`.** The run's lifetime passed: 24 hours unless the agent set another value, which no event reports. Paused time counts.